`self_hosted` is the config type that selects a self-hosted sandbox in Claude Managed Agents (beta), placing tool execution in your own infrastructure or VPC.

```
config: {type: "self_hosted"}
```

The setup also relies on the `ANTHROPIC_ENVIRONMENT_KEY` and on a worker that you run. There are two ways to run that worker: call `EnvironmentWorker.run()` from the SDK, or use the `ant` CLI:

```
ant beta:worker poll
```